**Can an API key add or remove admins via the Admin API?**

Only under an exception. In a Claude Console organization, an admin has to turn on **Allow API keys to perform sensitive actions** on the Console's Security page before any API key can invite an admin, give a member the admin role, or change or remove an admin.

Personal keys and service account keys face a second condition: the account linked to the key must itself be an admin. A personal key belonging to a non-admin can't manage admins even with the setting on.

Weigh the risk first. With the exception on, someone who finds a leaked key can perform sensitive actions too, so turn the setting off once nothing needs it.